**`compaction`: the history decides whether it's accepted**

`compaction` is the Claude Messages API parameter for compaction on demand. Whether a request may set it depends on the contents of `messages`. With async tools, a running result is a `tool_result` with `status: "running"`, and a late result is a further `tool_result` sent afterward for the same call. If either kind is present, the request returns a 400 error, including when all calls have ended. The `compact_20260112` edit, which compacts at a token threshold, is a separate mechanism and is supported.